# Design note: four decisions behind MCP URL mode elicitation

SEP-1036 is the Model Context Protocol (MCP) proposal, created 2025-07-22 and now Final, that gave elicitation a second mode. Form mode collects structured data in band through the client. URL mode sends the user to an external URL for sensitive interactions. The reasoning below reflects the design as accepted; the current specification governs present requirements.

**One mechanism with two modes.** A separate out-of-band mechanism was considered first. The authors extended elicitation instead, for three reasons: both patterns exist to gather information from users, two similar but separate mechanisms for one purpose would be confusing and error-prone, and a `mode` parameter already divides the patterns cleanly.

**The client stays out of the sensitive step.** Letting the client act as an OAuth client to a third-party authorization server was rejected. Once the client holds user tokens from that third party, the MCP server turns into a token passthrough server, and that pattern is explicitly forbidden. Payment flows raise a parallel problem: the client would have to perform PCI-compliant payment processing, which is not a desired requirement for MCP clients.

**The server does not wait.** URL mode flows are asynchronous, or "disconnected", on purpose. A payment or an external authorization can run for minutes or longer, and an end-user who abandons it may never finish. For that reason the server does not block on completion.

**URLs have exactly one home.** A URL may appear only in the `url` field of a URL mode request, and form mode disallows URLs. This clear rule lets client implementers build interfaces that match the security model. A client could, for instance, refuse to turn a URL in a form mode request into a clickable hyperlink, making it less likely that a user follows a malicious link from a malicious server.